**I let `/code-review --fix` run in the background in Claude Code and didn't like the fixes. After rewinding, some files reverted and others didn't. What gives?**

A background `/code-review --fix` run counts as a subagent whose edits Claude Code doesn't fully restore. Rewinding brings back only the files Claude had already edited in your conversation, which explains the ones that reverted. The subagent's edits to other files stay, so use version control, such as Git, to undo them.

The same rule covers every subagent except one kind: a skill with `context: fork` running in the foreground, whose edits rewind as usual. A forked skill running in the background, which is the default, behaves like your review run.